Bukola Vu runs operations at a logistics company and has been clicking through requests from colleagues who hit their spending cap, one at a time. She wants a script to clear them. The Claude API has an endpoint for this, Approve Spend Limit Increase Request: `POST /v1/organizations/spend_limit_increase_requests/{spend_limit_increase_request_id}/approve`. It approves one pending spend limit increase request, named by the `spend_limit_increase_request_id` path parameter, so her script makes one call per request. The `anthropic-version` header is optional.

```bash
curl https://api.anthropic.com/v1/organizations/spend_limit_increase_requests/$SPEND_LIMIT_INCREASE_REQUEST_ID/approve \
    -H 'Content-Type: application/json' \
    -H 'anthropic-version: 2026-10-21' \
    -H "Authorization: Bearer $ANTHROPIC_API_KEY" \
    -d '{"amount": "50000", "period": "monthly"}'
```

The request ID goes in the URL path, and the new limit goes in the JSON body.